**Side by side: a retry on another model and a resume under server-side fallback**

Resumable Messages (beta) on the Claude API involves two follow-up requests that both carry a token and are easy to confuse. One hands a *refused* turn to a different model. The other continues a *paused* turn of a request that uses server-side fallback.

| | Retry after a refusal | Resume after a pause |
| --- | --- | --- |
| Trigger | `stop_details.resumption.type` is `available_on_other_model` | The turn paused |
| `model` | A model that a fallback credit retry allows | Unchanged |
| `fallbacks` | Left out | Unchanged |
| Who writes next | The other model | The model that paused, even if it is the fallback model |

The retry has a deadline of 5 minutes and carries its token in `resumption.token`. On a message thread, it sends the whole conversation, in a new create request or with `thread` omitted. Beyond `resumption`, it may change the same fields as a fallback credit retry; these appear in the "Can change" and "Can be removed, not added" rows of the "Fields that must match" table for fallback credit.

The link to fallback credit also covers the credit itself. The resumption token replaces the fallback credit token and grants the same credit. A restart on another model with no token gets none.

The resume has a limit of its own: it does not fall back, although `fallbacks` is still in the request. If Claude refuses the resuming request, start the turn again. When the pause was at `pause_turn`, a retry on another model, the left-hand column above, might be available instead.